**Reading a session thread's events as a list in the Claude API beta**

A built-in tool call's result can appear under either of two event types in a session thread, `user.tool_result` or `agent.tool_result`, and a client of the Claude API beta should be written to handle each of them. This applies when fetching a thread's events as a list, which is done with a GET request naming the session and the thread:

```
GET /anthropic/v1/sessions/{session_id}/threads/{thread_id}/events
```

Anthropic's beta reference titles this operation List Session Thread Events.